Create Version adds a new version to an existing skill in the Claude Platform Skills API. Versions are a sub-resource of a skill, so the path nests them under the skill's ID: `POST /v1/skills/{id}/versions`. For the skill `skill_abc123`, that becomes:

```
POST /v1/skills/skill_abc123/versions
```

Create Skill (`POST /v1/skills`) is the separate operation for a skill that does not exist yet.